An interior designer juggling six client projects has notes about fabrics, measurements and quotes all mixed together. He would like them grouped by client, and he asks himself whether Claude can do the sorting or can only read what is there.

His notes live in Mem, an AI notebook in the Claude Marketplace, where notes can be added to collections. Mem's integration with Claude includes seven collection tools. For looking around there are `list_collections`, `search_collections` and `get_collection`. For setting up and removing collections there are `create_collection` and `delete_collection`. For filing there are `add_note_to_collection` and `remove_note_from_collection`.

With his Mem knowledge base connected, the designer can ask Claude to create a collection for each client and add the matching notes to it. One of the listing's example prompts shows the phrasing: "Create a note from this chat and add it to our GTM collection."